**If IT already owns access in Claude Enterprise, why would a risk person need to approve connectors too?**

A connector that can write adds data risk, and Claude Academy's example company, Pluto, shows how to handle that. At Pluto the IT lead owns the Access decision, which covers surfaces and connectors, because that person also owns the directory and sign-in. Any connector grant that writes, however, is co-signed by the risk lead for Payments & Trust.

The co-signature in that example applies specifically to write-capable grants, and the IT lead remains the owner of the decision. Your arrangement may differ, but the Access decision should involve someone who answers for data risk and can sign off on connector access.